Resumable Messages, a beta feature, has the Claude API skip certain tool calls after another model takes over a refused turn. A call is skipped when two conditions hold: it has no result, and it comes before a `fallback` block in the same `assistant` message. The `fallback` block marks where the other model took over. The application must not run a skipped call, though it still sends the call back as received when it is a complete block.